Detecting a cross-account drop takes an opt-in, since the request succeeds even when the API discards a Claude Fable 5.2 or Claude Mythos 5.2 thinking block sent by an account that isn't linked to the one that produced it. The sign to look for is an entry in the response's `input_transformations` with `reason: "organization_binding_mismatch"`, one per dropped block. On the Claude API and Claude Models on Google Cloud (Google managed), you get those entries by sending the `thinking-binding-controls-2026-08-01` beta header.